**FAQ: client configuration and robustness in the Anthropic Java SDK**

**Can I configure the client with Java system properties?**
Yes. Version 2.3.0 of anthropic-sdk-java (2025-08-05) allowed configuring env via system properties, and it added HTTPS config options.

**My build shrinks code with ProGuard. Which release addressed that?**
ProGuard compatibility was ensured in 2.3.0.

**What did 2.3.0 add for building requests and handling errors?**
It added `put(String, JsonValue)` methods on both `QueryParams` and `Headers`, allowed setting additional multipart body props, and introduced a retryable exception.

**When did access to the request body and URL appear?**
A request body setter and getter were exposed in 1.1.0 (2025-04-03). The `HttpRequest#url()` method came much later, in 2.12.0 (2026-01-29).

**Which release made response parsing more forgiving?**
Deserialization, the step that turns JSON into Java objects, improved in 1.1.0: datetimes were parsed more leniently and unions (values that can be one of several types) more robustly. That version also added an enum validation method and gave ContentBlockDelta events their own schemas.

**Can I configure the executor that the dispatcher uses?**
The dispatcher executor service became configurable in 2.12.0.

**Why do my requests carry `X-Stainless-Kotlin-Version`?**
The client started sending that header in 2.12.0.

**Does the Java client work with Microsoft Foundry?**
Support for Anthropic models on Microsoft Foundry was added in 2.12.0.